Priya dispatches vans for a courier business. Her system can send a file of deliveries once a day, and she hopes to use it to see which drivers are free right now.

A once-a-day file cannot answer that. The build-connector skill in Anthropic's Small Business plugin names latency as the main weakness of a scheduled export, the build path in which a system emails or drops a file on a schedule and the file is then parsed and used. A daily export cannot support anything needing same-hour data.

The skill tells Claude to say so rather than letting the owner discover it. In Priya's case that means stating up front that the daily file will not show current driver availability. For a need that comes up only once daily, the skill considers the same export often strictly better than a live integration.